**Is a self-hosted Agent Proxy the same as Agent Proxy?**

*I've seen both names while reading up on Claude Tag and assumed they were one component. Is there a difference?*

There is: they are separate, and they differ in who runs them and which environments they serve. An environment is the sandboxed compute configuration a Claude Tag session runs in. A self-hosted Agent Proxy is a proxy you run in your own network, and it carries the outbound traffic of sessions in a self-hosted environment. Agent Proxy, without the qualifier, is the network layer that injects credentials into Claude's outbound requests, and Anthropic runs it for Anthropic-hosted environments.